**Spend limit scope**

A scope in the Claude Enterprise Admin API (public beta, Enterprise plans with usage credits enabled) identifies the level at which a spend limit is written or resolved.

| Type | Field | Meaning |
|---|---|---|
| `user` | `user_id` | A specific member; matches IDs from the Admin API users endpoints |
| `seat_tier` | `seat_tier` | A seat tier default, fully qualified, such as `enterprise_standard` or `enterprise_tier_1` |
| `rbac_group` | `rbac_group_id` | A group default |
| `organization` | none | The organization-wide default |

Because `scope.type` is an open string, clients should treat unknown values as opaque and fall through rather than fail.